**If I upload my ELA lesson, is the `k12-lesson-differentiation` skill meant to reword the student-facing parts instead of pasting them into the new worksheets?**

Yes, rewording is the instruction. The ELA reference file of the skill, `references/ela.md` in Anthropic's anthropics/k12-teacher-skills repository, includes a rule labeled "Copyright." It tells Claude: "do NOT reproduce the source lesson's student-facing text verbatim — rewrite as original content." The source lesson is the existing lesson that a teacher supplies for adapting into tiers. Its wording for students is to be written fresh for copyright reasons. The academic standard is treated differently: the same file has the CCSS-ELA standard entered verbatim in `shared.standard_code` and `shared.standard_text`.